How many online lookups did one answer need? An agency that resells a real estate research assistant wants to bill each client for them. Its developer currently walks through every reply and tallies blocks by hand.

The Messages API already reports the figure. A response in which Claude used the web search tool has a `usage` object, and `usage.server_tool_use.web_search_requests` holds the number of searches. It sits next to `input_tokens` and `output_tokens`:

```json
{
  "usage": {
    "input_tokens": 6039,
    "output_tokens": 931,
    "server_tool_use": {
      "web_search_requests": 1
    }
  }
}
```

This example shows one search. For the agency's Python service calling `claude-opus-5-6`, the fix is to store all three numbers for each client request. Keeping them together matters for billing, because web search usage is charged in addition to token usage.